**Forum thread: "Will my Claude batch on Amazon Bedrock reroute refusals for me?"**

**Question.** I run batches of Messages API requests against `claude-sonnet-5-6` on Amazon Bedrock. If a safety classifier declines one, does it get passed to another model automatically? Is there a credit that offsets the cost of retrying? We may also move part of the workload to Microsoft Foundry with `claude-haiku-5-5`.

**Accepted answer.** Nothing is rerouted automatically. Claude batches have no server-side fallback. The declined request is returned as a `succeeded` result whose message has `stop_reason` set to `refusal`, and your code has to collect such requests and send them to another model.

There is no credit either. Fallback credit is unavailable for a batch refusal because no credit token comes back with it. Budget for the retry to pay for writing any cache a second time.

Both of your deployments are covered. Anthropic marks retrying refused batch requests as stable on seven platforms: the Claude API, Amazon Bedrock, Amazon Bedrock (bedrock-runtime), Claude Platform on AWS, Claude Models on Google Cloud (Anthropic managed), Claude Models on Google Cloud (Google managed) and Microsoft Foundry.

Both of your models are among the twelve listed as supported. The Sonnet entries are `claude-sonnet-5-5` and `claude-sonnet-5-6`, and the single Haiku entry is `claude-haiku-5-5`. Opus appears as `claude-opus-5`, `claude-opus-5-5` and `claude-opus-5-6`. The other six are `claude-fable-5`, `claude-fable-5-1`, `claude-fable-5-2`, `claude-mythos-5`, `claude-mythos-5-1` and `claude-mythos-5-2`.

**Follow-up from the asker.** So a dashboard that shows every result as `succeeded` could be hiding refusals?

**Reply.** Yes. Check the stop reason on each succeeded message.